**Carry the container forward after a pending call**

Returning a tool's result is not enough to continue programmatic tool calling on the Claude API. Once a tool that sets `AllowedCallers` has produced a pending `ToolUseBlock`, the next request also has to name the container by its id; a request without it is rejected. Go code wraps the id with `anthropic.String` and places it in the `OfString` member of `anthropic.MessageCreateParamsContainerUnion`:

```go
id := response.Container.ID
next.Container = anthropic.MessageCreateParamsContainerUnion{OfString: anthropic.String(id)}
```

Here `next` is the `anthropic.MessageNewParams` value for the follow-up request.